**Q: I'm tired of telling Claude, in every single chat, that gifts are in the donor database and grant files are on the shared drive. Is there a fix?**

Yes. Run the `/where-things-live` skill from the Claude for Nonprofits plugin in Claude Cowork. It builds a map that lists each kind of record and where you keep it. From then on, the plugin's other skills check the map before they ask you where a record is. The map carries over to later chats only if memory is turned on and the task runs in the cloud. You can start with a request like this:

```
I want to stop explaining where our records are in every chat. Can you ask me about each kind of record and put my answers in a map? Show me the map before you save it.
```